Marcus, a finance controller, learns that three outside tools now charge their Claude usage to his company's account. He wants a ceiling on each, a way to see which one costs the most, and an exit if a tool is dropped.

Linked billing on the Claude Platform, the beta feature that bills third-party platform usage to a customer's organization without a shared API key, covers all three. For the ceiling, customers can set a monthly spend limit for each platform, or a default that applies to each one. For visibility, Console shows spend for each linked platform, so Marcus can compare the three. For the exit, customers can unlink at any time, directly from Console.